**What does the Bronto connector for Claude actually do?**

The Bronto connector, listed in the Claude marketplace, lets you ask about your observability data in plain language. Observability data is the telemetry your systems emit, which Bronto stores and searches. Once Claude has found something useful, the connector can turn that finding into three kinds of lasting objects: monitors, which catch the same problem automatically next time; saved searches, which keep a useful query and its view for your team; and Investigation Reports. A typical session therefore has two halves. First you describe what you want to know about production and Claude queries Bronto for it. Then you ask Claude to keep the result, for example as a monitor or a saved search.